The HTTP status of a streamed Claude Messages API request does not show whether the stream was interrupted. The API returns a 200 success status as soon as the stream starts, before any text has arrived. An interruption that comes afterward, such as a dropped connection or an error event, is not reflected in it. Code has to catch the errors that an interruption raises instead. In the Anthropic Python SDK, version 1.0 and later, those are `anthropic.APIError` and `httpx2.TransportError`; earlier versions use `httpx` in place of `httpx2`.